**Q: We run a mix of Claude 4.x models, Sonnet 5 and Haiku 3.5. How long must a prompt be on each before caching kicks in?**

Claude prompt caching ignores prefixes below a per-model minimum, without an error, even when they carry a `cache_control` marker. The floors for this group are:

| Minimum prefix | Claude models |
|---|---|
| 1024 tokens | Opus 4.8, Opus 4.1, Opus 4, Sonnet 5, Sonnet 4.6, Sonnet 4.5, Sonnet 4 |
| 2048 tokens | Opus 4.7, Mythos Preview, Haiku 3.5 |
| 4096 tokens | Opus 4.6, Opus 4.5, Haiku 4.5 |

With a mixed fleet, one prompt can behave differently per route. A 1500-token prefix clears the bar on Sonnet 4.6 but falls short on Opus 4.7 and Haiku 4.5.